**Code Mode in sandboxed sessions (Claude Desktop on 3P)**

Code Mode is an experimental Claude Code feature in which Claude writes scripts that call its tools. In Claude Desktop on third-party (3P), starting with version 19.39161.0, an administrator can let users turn it on in Code sessions that use the sandbox. It stays off until a user enables it in their own Claude Code `settings.json` file.

Allowing it carries a risk, because the scripts that Claude writes run outside the sandbox. When a web page or a file misleads Claude, a script can act with the user's full access and contact hosts that `allowedEgressHosts` doesn't list.